**Synthetic test cases are good enough to evaluate an agent all the way to launch, aren't they?**

Not in the view of Anthropic's forward deployed engineers. Their agent-building playbook grants that synthetic data can sound like a good workaround, but advises against relying on it beyond first prototypes. The stated reason is that good eval quality is hard to reach with synthetic data.

They consider sanitized and masked historical data the better option, because it keeps the structure and the messiness that the agent will actually face. This follows the playbook's general position on eval data, which is that the closer it is to production, the better.